**Do I have to hand-write the extraction instructions for the Haiku workers in the Cookbook's earnings example?**

No. In the Claude Cookbook recipe "Using Haiku as a sub-agent," Claude Opus 5.5 acts as the orchestrator, the model directing the work, and it writes the prompt for the Claude Haiku 5.5 sub-agents from the user's question. The Python function `generate_haiku_prompt(question)` makes that request with `model="claude-opus-5-5"` and `max_tokens=2048`, where `client` is an `Anthropic()` instance:

```python
def generate_haiku_prompt(question):
    messages = [
        {
            "role": "user",
            "content": [
                {
                    "type": "text",
                    "text": f"Based on the following question, please generate a specific prompt for an LLM sub-agent to extract relevant information from an earning's report PDF. Each sub-agent only has access to a single quarter's earnings report. Output only the prompt and nothing else.\n\nQuestion: {question}",
                }
            ],
        }
    ]
    response = client.messages.create(model="claude-opus-5-5", max_tokens=2048, messages=messages)
    return "".join(block.text for block in response.content if block.type == "text")
```